# Design note: network paths in and around the sandbox

Claude Desktop on 3P runs the commands of a task (`curl`, `pip`, `npm`, and so on) in a sandboxed shell. Several kinds of traffic relate to that sandbox, and they do not share one route. In this note, the pinned key is the managed configuration key `egressProxyUrl` or `egressProxyPacUrl`, and the app proxy is the pinned key's proxy or, with no key set, the OS proxy.

| Traffic | Route |
| - | - |
| Sandbox download from `downloads.claude.ai` | App proxy |
| Shell commands, macOS and Windows | Pinned key if set, otherwise OS proxy settings |
| Shell commands, Linux | Direct |
| The virtual machine's own update checks | Direct |
| EDR sensor in Claude's virtual machine | No proxy settings from the app |

**Shell commands.** On macOS and Windows, a pinned PAC (proxy auto-configuration) script is evaluated for each request inside the sandbox. Without a pinned key on Windows, the shell follows only the user's own proxy settings, so a proxy that policy sets for the whole PC has to be pinned before the shell uses it. Linux commands get no proxy even when a key is pinned.

**Update checks by the virtual machine.** These go out with no proxy. The `allowedEgressHosts` list, which restricts hosts for shell commands on every platform, does not limit them.

**Endpoint detection and response (EDR).** An organization can run its EDR sensor in Claude's virtual machine. The app supplies the sensor with no proxy settings, so a design should not count on the pinned key for sensor traffic.